**We pinned `claude-sonnet-4-6` and haven't touched our prompts, yet the outputs have recently seemed slightly different. Did the weights get changed without notice?**

The weights didn't change, since they're fixed for a given Claude model ID, including `claude-sonnet-4-6` for Claude Sonnet 4.6. The likeliest explanation is an update to the serving infrastructure, meaning the components that surround the model. These include the request router, the safety classifiers and the sampling logic, and they can change over time.

Such updates occasionally produce minor differences in observable behavior while the ID and weights stay exactly as they were. When a previously stable model ID starts behaving unexpectedly, an infrastructure update is the most probable cause. An updated version of the model itself would arrive under a new ID.